A museum's ticketing backend serves sales reports and other functions from one host. The developer wants Claude's login attached only to calls for reports.

A Bundle credential in the Claude Tag API (beta, Claude Enterprise organizations only) can be narrowed this way. The `POST /credentials` request that adds one has three required fields. `display_name` is a string that names the credential. `allowed_hosts` is a list of strings giving the hosts that receive it. `auth` is an object containing the secret and settings for a single credential type, such as `basic`.

The fourth field, `path_prefixes`, is an optional list of strings that sets which paths get the credential. When it is omitted, the default is every path. The developer therefore puts the ticketing host in `allowed_hosts` and lists the reporting paths in `path_prefixes`.